`fetchOptions` is an object of `RequestInit` options that the Anthropic TypeScript SDK accepts when you create the client or make a request. It customizes `fetch` settings while leaving the `fetch` function itself unchanged. Options given on a request override those given on the client. Proxy configuration also lives here, using options specific to Node.js, Bun or Deno.

```typescript
const client = new Anthropic({
  fetchOptions: {
    // `RequestInit` options
  }
});
```